**Handling notifications raised by a Claude Code mod**

Mods, the plugins whose hooks are JavaScript functions running inside Claude Code's process, can raise notifications by calling `$.ui.notify`. A regular `Notification` hook can react to them. When the mod supplies no title of its own, the `title` field that the hook receives falls back to the name of the mod. To run a handler for these notifications alone, set the matcher to `plugin_notification`.